# Questions and answers: building and joining with the Zoom Meeting SDK for Windows

The answers reflect the `zoom-meeting-sdk-windows` skill, which belongs to the partner-built Zoom plugin in the anthropics/knowledge-work-plugins repository.

**Why does the build complain about `uint32_t` or `AudioType`?**
The skill puts such build errors down to SDK header dependencies, and its fix is to correct the include order.

**What does an abstract class error point to?**
Some virtual methods have not been implemented. The skill's interface methods reference gives the required set as 6 auth methods plus 9 meeting methods.

**The project compiles, yet no callbacks arrive. What is wrong?**
A missing Windows message loop is the cause that the skill names. That loop is the code that retrieves and dispatches Windows messages, which the SDK uses to deliver callbacks. The skill places this problem first among the most critical issues from real debugging and claims that it explains 99% of issues.

**Can an app join a meeting that belongs to another account?**
Beginning March 2, 2026, an app joining meetings outside its account must be authorized, the skill states. Three tokens are accepted for this, and the app uses one of them: an App Privilege Token (OBF), a ZAK token or an On Behalf Token.

**Where do the ZAK and On Behalf tokens go?**
Both are fields in JoinParam, the parameters for joining a meeting. The ZAK token, short for Zoom Access Key, is passed as `userZAK`. The On Behalf Token, which is for specific use cases, is passed as `onBehalfToken`.